Conversation history, the sidebar and context handling in Anthropic's browser research analyst all come from Claude Managed Agents sessions. A transcript replays from the event log of its session, the sidebar is the sessions API, and the session does its own compaction and prompt caching. The link between page and agent is a shared identifier: a `useChat` conversation ID is a Managed Agents session ID. With this design, the server of the Chat SDK × Claude Managed Agents quickstart in anthropics/claude-quickstarts stores nothing.